This morning an accountant told Claude how she likes reports formatted, and a new chat an hour later showed no sign of it. Details from her "Audit prep" project never surface in ordinary chats either. Her firm's Claude Team organization uses the legacy memory experience, which a small number of Team and Enterprise organizations still have.

Both symptoms match how legacy memory works. Claude automatically summarizes conversations into a memory summary, a synthesis of key insights across the chat history. It is updated every 24 hours and provides context for every new standalone conversation, so a preference stated this morning may not be reflected yet. The synthesis excludes chats in projects. Each project has its own separate memory space and dedicated project summary, kept apart from other projects and from non-project chats, so the audit details stay inside that project.